To learn how long each strand of agent work takes, Arjun has wrapped his code in stopwatch calls and writes the results to a spreadsheet. He builds tooling for a travel booking site and would prefer numbers reported by the service itself.

Get Session Thread, a beta Claude API endpoint for Managed Agents, includes timing in its reply. A request to `GET /v1/sessions/{session_id}/threads/{thread_id}` returns one execution thread of a session, and the example response contains a `stats` object:

```json
{
  "stats": {
    "active_seconds": 0,
    "duration_seconds": 0,
    "startup_seconds": 0
  }
}
```

The three figures are `active_seconds`, `duration_seconds` and `startup_seconds`; the zeros are just sample values. Arjun gives each of them a column in his spreadsheet and fills the columns from the thread object. An `active_seconds` field also appears under `usage` in the same example, so he labels which object each number came from.